**Update User Profile with curl on the Claude API**

Update User Profile is the beta Claude API endpoint that changes selected details of a user profile. The curl call below targets `api.anthropic.com`, passes the API key as a bearer token in the `Authorization` header, and sends `anthropic-version: 2026-10-21`. Its body sets `account_status`, inside `external_user_details`, to `"suspended"` on the profile whose ID is in `$USER_PROFILE_ID`.

```bash
curl https://api.anthropic.com/v1/user_profiles/$USER_PROFILE_ID \
    -H 'Content-Type: application/json' \
    -H 'anthropic-version: 2026-10-21' \
    -H "Authorization: Bearer $ANTHROPIC_API_KEY" \
    -d '{
          "external_user_details": {
            "account_status": "suspended"
          }
        }'
```